# Comparison: "Create with Claude" and "Set up manually" in Claude Cowork

A scheduled task replaces repeated requests with a single description. Claude then runs it automatically on a recurring schedule, or on demand, and delivers a finished report, briefing, or summary each time. All paid plans include the feature. Cowork provides two routes for creating one, and both begin the same way: click "Scheduled" in the left sidebar, then "New task" in the upper right.

| | Create with Claude | Set up manually |
|---|---|---|
| What opens | A new task auto-filled with a prompt asking Claude to create a scheduled task | The **Create scheduled task** modal |
| How details are gathered | Claude may ask questions with multiple choice responses | You enter the task name, prompt, approval mode, and frequency |
| Before confirming | Claude states the task's name, its schedule, and what it does | You may add a model and a folder, both optional |
| Final click | "Schedule" | "Save" |

Either route ends with the task listed on the **Scheduled tasks** page.

The guided route fits a person who has a goal, such as following industry news, and would like Claude's questions to shape the details. The manual route fits someone who wants to write the prompt directly and select among the frequencies: hourly, daily, weekly, on weekdays, or manually. Note that choosing a folder there turns on **Require this computer**, so the task runs only while the computer is awake and Claude Desktop is open; that option is offered only to organizations with Computer access turned on.